Agents for a stationery brand's copywriting tool refer to Claude models by model ID, while the company's Microsoft Foundry resource holds deployments named things like `copy-prod`. The developer sketches a small rewriting proxy to swap one name for the other.

A self-hosted Claude Managed Agents server can do the swap itself. `inference.model_id_overrides` is a map from a model ID to the exact ID that the provider expects, and with the `foundry` provider, that expected ID is a deployment name. Each entry has this form, with the agent's model ID as the key:

```yaml
<model ID>: copy-prod
```

The map has no default and no environment variable, so it goes in the server's YAML settings file, and the server needs a restart afterward. It also works with `bedrock` and `vertex`, where the value is the exact model ID that the provider expects. No other provider uses it.